Choosing between design options calls for a ranking that can be traced to evidence. In Claude for Manufacturing, asking "which design should we pick?" or "Score these against the requirements" produces a ranked comparison with citations, built from the user's filled-in matrix and any existing analysis. Failing a hard requirement removes an option from contention entirely instead of lowering its score, and per the plugin's README an unfilled cell is not given a made-up value. This comparison is the work of the `trade-study-report` skill.